Blackthorn Forge MCP, Blackthorn's MCP server for Salesforce events, gives Claude tools for records about the people and organizations connected to an event. For attendees and registrations, Claude can create, update, look up and manage records. For speakers and sponsors, Blackthorn lists two actions, create and update, which apply to records tied to the user's events.